The product manager for a meeting-minutes app is reviewing a pull request and asks a plain question: when should live transcription stick to one language, and when should it be left free to switch?

In Zoom RTMS, the WebSocket protocol that streams meeting media, the switch is `enable_lid` in the transcript media handshake, where LID stands for Language Identification. Setting `enable_lid: false` locks the transcript to the language named in `src_language` instead of auto-switching. The RTMS connection reference in the Zoom Plugin, a partner-built Claude plugin in Anthropic's knowledge-work-plugins repository, recommends that setting in three cases:

- the meeting should stay on a known language;
- language switching is undesirable;
- more predictable downstream transcript processing is wanted.

Her app feeds transcripts into English-only minutes templates, so the first and third cases apply, and she approves `enable_lid: false` with `src_language: 9` for English.